**Troubleshooting Anthropic Sandbox Runtime (`srt`): symptom, cause, fix**

**Jest hits permission errors.** Watchman reads files beyond the sandbox boundaries. Run `srt "jest --no-watchman"`, and Jest uses its built-in file watcher.

**A failing command reports exit status 0 on Linux.** Up to v0.0.77 this could happen in a wrap that restricts the network when `binShell` was zsh. The wrapper's cleanup trap finished with a bare `exit`, and zsh gives that the status of the trap's last command. The first release after v0.0.77 reports the wrapped command's own status. Neither bash, the default, nor dash had the problem.

**Every command fails with `Operation not permitted` while writing a uid map.** The caller has euid 0 and lacks `CAP_SETFCAP` in its capability bounding set, so `initialize()` also refuses to start. Linux 5.12, and older distribution kernels with the backport, let a namespace map uid 0 only if its creator held that capability. Grant it to the calling process or run as a non-root user.

**User namespaces lack capabilities on Ubuntu 24.04 or later.** The default `kernel.apparmor_restrict_unprivileged_userns` strips them, though bubblewrap and the seccomp isolation layer need them. Add an AppArmor profile granting `userns` to the relevant binaries, or run:

```bash
sudo sysctl -w kernel.apparmor_restrict_unprivileged_userns=0
```

**`unshare: unshare failed: Operation not permitted` inside the sandbox on Linux.** `srt` blocks new user namespaces by default, which breaks `unshare -r`, rootless podman and buildah, the Chromium and Electron namespace sandbox, and a nested bubblewrap or `srt`. A nested bubblewrap suggests a `sysctl`, which does not apply here. Under a root caller, `unshare -m`, `nsenter` and `ip netns exec` also stop working. The option `allowNestedUserNamespaces: true` cures it, after which `denyWrite` and the mandatory denies cannot be counted on for those commands.